The code of a tenant maintenance-request sorter now runs on the `anthropic` Python SDK 1.x, and one module begins with `import httpx2 as httpx`. Everything works, yet the dependency file never mentions that package and still lists the older `httpx`. The developer asks which of the two belongs there.

`httpx2`, the maintained fork of `httpx` that 1.x uses for HTTP, is present because it installs transitively with `anthropic`. A package the project imports directly should still be declared, so it gets its own entry, written as `httpx2>=2.0`. If no module imported it directly, no entry would be needed.

The old `httpx` line is a separate decision. It stays only if the project uses that library for something other than the SDK, for example calling a property-management service. In this sorter nothing else touches it, so the line comes out.